Even a read of a Claude Tag Bundle's credentials, domain entries, plugins, or repositories can be refused with a `403` that carries no error code. In the beta Claude Tag API for Claude Enterprise organizations, one cause of this is the organization's use of a customer-managed encryption key, or CMEK. The Anthropic account team can say which restrictions on changing Bundles are in effect for such an organization.